**Long-time SSH user here. Can I still reach my server that way now that Claude Science is in Claude, and is it sandboxed?**

SSH still works, and it is not sandboxed. In Claude Science (beta), you connect to the server or cluster from the Claude desktop app using your existing SSH key. Shell commands run without a sandbox, just as they did in the standalone Claude Science app. If you want code limited in the files and sites it can reach, use remote control, the recommended connection method, which runs code in a sandbox by default.

On Team and Enterprise plans, SSH is on by default, although it isn't available to every organization yet. HIPAA organizations have their own steps for SSH and can't use remote control.